**Declaring desktop control for an invoice-entry bot**

A developer at an accounting firm is building a bot that keys invoices into an old desktop ledger program. She wants Claude to see the screen and work the mouse, and she needs to know which fields the request declaration may carry.

Claude's computer use tool fits this job. On the Claude API it is declared as one toolset entry in the `tools` array, and that entry gives Claude 17 member tools such as `screenshot` and `left_click`. The entry accepts four parameters. Only `type` is required, and its value is `computer_toolset_20260801`. The other three are optional: `configs` for per-member settings, `cache_control` for a prompt caching breakpoint, and `allowed_callers`, whose only accepted value for this toolset is `["direct"]`.

An entry that spells out the caller looks like this:

```json
{
  "type": "computer_toolset_20260801",
  "allowed_callers": ["direct"]
}
```